Enterprise Frontier Safeguards (EFS, beta) on Claude Models on Google Cloud (Anthropic managed) calls for a wait before a new workspace takes real traffic. The clock starts when the first new object arrives under `safeguards-data/slab/` in your organization's folder of the bucket. Until 10 minutes have passed from that moment, the new workspace should get nothing but test requests, and your real traffic should stay on your existing workspaces.